Reading through a Model Context Protocol (MCP) proposal with a highlighter, Wei is unsure which sentences need an entry in the test coverage list. Some say MUST, some RECOMMENDED and several MAY.

SEP-2484 (created 2026-03-27, status Final) sets the bar for the traceability file, the `sep-NNNN.yaml` file that maps requirements to conformance checks or exclusions. It is complete when every MUST, MUST NOT, SHOULD and SHOULD NOT in the SEP's Specification section has a row. The RFC 2119 equivalents SHALL, REQUIRED and RECOMMENDED count too. MAY requirements need no rows, so Wei can skip those.

SHOULD-level rows look like any other:

```yaml
  - check: sep-1234-qux-present
    text: "SHOULD include `qux` when available"
```

The difference appears at run time, where checks for SHOULD-level requirements report as warnings rather than failures.